A property-management software company considers putting its Claude storage bucket in a shared AWS account where many engineers have broad rights. The team lead also wants a record of who removes files.

For an Enterprise Frontier Safeguards (EFS) bucket, the choice of account matters. Anyone there who can create IAM roles, or who holds wide S3 and KMS rights, is able to read transcripts, review files and file metadata, delete files, and cut off Anthropic's access. That is worth weighing before the account is shared.

For the record of deletions, the lead turns on CloudTrail data events for this bucket. Each delete made by a role then produces an event naming the role and its source identity, the label Anthropic uses for a session's job. Files removed by lifecycle expiry do not appear in those events.